**Do I have to create the issuer, service account and rule for Claude API Workload Identity Federation one by one? I keep worrying I'll wire them together wrong.**

A wizard does it in a single pass. In the Claude Console, open the Workload identity page at `platform.claude.com/keys/workload-identity` and select **Connect workload**. The guided flow builds all three resources: the federation issuer that registers your identity provider, the service account your workload acts as, and the federation rule that binds the two. Afterward it verifies the connection end to end, which addresses your worry about wiring.

If you would rather drive this from scripts than from the Console, the Admin API can manage the same Workload Identity Federation resources programmatically.